Near the end of a long data addendum, a SaaS company's counsel reaches the clauses on inspections, cross-border data flows, end-of-contract cleanup and who pays for a breach. He needs a checklist for each.

The dpa-review skill in Anthropic's claude-for-legal privacy-legal plugin sets out what a Data Processing Agreement should contain. Audit rights should state the method (report vs. on-site), frequency, notice and cost allocation; on-site audits on tight notice are a common fight. International transfers should identify the transfer mechanism and supplementary measures and reference a transfer impact assessment. Deletion/return should give a post-termination timeline, certification and a backup carveout, and the skill flags "commercially reasonable" deletion as unclear. Liability is checked for whether it sits within the MSA cap or separately, and for carveouts. The skill describes uncapped data breach liability as existential.